Someone inherits a podcast transcript summarizer and needs to know which release of the Python client for Claude it really runs before planning an upgrade. The requirements file has a loose range, so reading it does not settle the question.

The `anthropic` Python SDK exposes its version as `anthropic.__version__`. Running this command in the project's environment prints the installed release:

```bash
python -c "import anthropic; print(anthropic.__version__)"
```

The new maintainer checks this alongside the declared requirement in manifests such as `pyproject.toml` or `requirements*.txt`. If the project is on 0.x, the move to 1.x includes a dependency bump. If it is already on 1.x, the bump is skipped and the remaining work is cleaning up call sites.